**Preparing for a review cycle with Claude**

Someone getting ready for performance reviews may need templates for self-assessments, for manager reviews and for calibration, along with help shaping feedback so that it is specific, actionable and fair. One workflow in Anthropic's HR Plugin (`human-resources`, from the `anthropics/knowledge-work-plugins` repository) supplies all of these. The user starts it explicitly by typing the slash command `/performance-review`:

```
/performance-review
```